**Full 1M before compaction in Claude Code cloud sessions: what are my options?**

There are three ways to raise the auto-compact window, the point where Claude Code compacts the conversation, on a native 1M model such as Opus 4.7 or later.

* Run `/autocompact 1M` inside a cloud session.
* For later sessions on one repository, commit a `modelSettings` entry to its `.claude/settings.json`.
* Add `CLAUDE_CODE_AUTO_COMPACT_WINDOW=1000000` to your cloud environment's variables, which applies to every model.

The repository entry names one model version:

```json
{
  "modelSettings": {
    "claude-opus-5-5": { "autoCompactWindow": 1000000 }
  }
}
```

A project's threads keep their own window, so don't expect them to follow. Idle conversations can also still compact below the size you set unless idle compaction is turned off.